**Q: Is `read_resource` in my MCP client only good for pulling one file's text, or can the rest of my app use it for more?**

It does more than fetch one file. In a Model Context Protocol (MCP) client, `read_resource` takes the URI of a resource, meaning data that the server exposes, and returns its contents. That makes it a building block that other components of your application can call to fetch document contents, list available resources, or integrate resource data into prompts for Claude.

On a document server, for instance, reading `docs://documents` returns the document names, while reading `docs://documents/report.pdf` returns the text of that one report. The same function serves both needs because the URI decides what comes back.